Halfway through refactoring a mobile game with Claude Code, Dev wants a survey of unused assets. He would like it handled as its own job, kept apart from the refactoring discussion, and done with a different set of tools than his main conversation uses.

This calls for a subagent rather than a skill. A Claude Code subagent runs in a separate context, takes a task, works on it independently, and returns results. It is the right choice in three cases: when a task should be delegated to a separate execution context, when the work needs different tool access than the main conversation, and when delegated work should be isolated from the main context.

Dev's survey matches all three. A skill would not give him that separation, because a skill's instructions join the existing conversation. He delegates the survey to a subagent and uses the results that it returns.